`shared_system`, in Anthropic's Python example of a Claude Message Batch with prompt caching, is a list of two text blocks passed as `system` to every request. The first block is a short instruction, `"You are a literary analyst."`. The second is the large document that all requests share. `cache_control` appears on that second block alone.

```python
shared_system = [
    {"type": "text", "text": "You are a literary analyst."},
    {
        "type": "text",
        "text": large_document_text,  # Shared across all requests
        "cache_control": {"type": "ephemeral"}
    }
]
```